**Q: After a Claude API conversation has fallen back to another model once, I've been dropping the `fallbacks` field on later turns since it already did its job. Any downside?**

There is a cost downside, so leave the field in. Server-side fallback, the beta feature that retries a refused request on another model, includes a behavior called sticky routing. When `fallbacks` stays in the request on later turns, sticky routing skips the first model.

That matters because an attempt on the first model is likely to be declined, and declined attempts can be billed: always when the model declines partway through its output, and in the billed categories when it declines before any output. An attempt that sticky routing skips isn't billed.